**The Share control on an artifact**

The **Share** control sits in the page header of a Claude Code artifact, the live web page a session publishes to claude.ai on Pro, Max, Ultra, Team, and Enterprise plans. You use it after opening the artifact in your browser. Sharing is a step you take yourself, because every new artifact begins as private, whether your session published it or a cloud scheduled task did.